**The limits of `allowed_callers`**

`allowed_callers`, the Claude API tool field that names where calls may come from, shapes how the tool is presented to Claude and is validated against `tool_choice`. It does not stop direct calls at the API level, so it should never serve as a security boundary. Even for a tool set to `["code_execution_20260120"]` for programmatic tool calling, a supported model such as `claude-opus-5-6` is strongly guided rather than blocked. Build the client to handle a direct `tool_use` block for every tool that it defines.